# Code review: a new service that fetches MCP tunnels

A pull request adds a new service that reads MCP tunnels from Anthropic's API. It contains this call:

```bash
curl https://api.anthropic.com/v1/organizations/tunnels/$TUNNEL_ID \
    -H 'anthropic-version: 2026-10-21' \
    -H 'anthropic-beta: mcp-tunnels-2026-05-19' \
    -H "Authorization: Bearer $ANTHROPIC_API_KEY"
```

**Comment 1, on the URL.** This is Get Tunnel on the Admin API, `GET /v1/organizations/tunnels/{tunnel_id}`. It is deprecated, `/v1/tunnels` on the Claude API has superseded it, and it will be removed after a migration window. Since this service is a new integration, please target `/v1/tunnels`.

**Comment 2, on the beta header.** Changing the path is only part of the work. The value `mcp-tunnels-2026-05-19` goes with the deprecated endpoint, and requests to `/v1/tunnels` should send this header:

```
anthropic-beta: mcp-tunnels-2026-06-22
```

**Comment 3, on the credential.** A scope names the permission that a credential carries. The Admin API endpoint works with `org:manage_tunnels`, while `/v1/tunnels` calls for a WIF token with `workspace:manage_tunnels`. Please arrange for the service to present such a token.

**Verdict: changes requested.** Three things move together: the path goes to `/v1/tunnels`, the beta header goes from `mcp-tunnels-2026-05-19` to `mcp-tunnels-2026-06-22`, and the scope goes from `org:manage_tunnels` to `workspace:manage_tunnels` on a WIF token. The older combination stays available through the migration window for integrations that already exist.